**Browser opens for Microsoft sign-in on a managed device**

A user on a managed device starts Microsoft 365 sign-in in Claude Desktop on 3P and gets a browser window in place of the system account picker. For a Windows device, check that it is Entra-joined or Entra-registered and that `microsoftAuthBroker` is not `disabled`. For a Mac, check three things: Company Portal is installed, the SSO configuration profile is deployed, and the broker redirect URI is registered on the connector's Entra app. These checks cover why the local Microsoft 365 connector did not use the OS identity broker.